**Q: For a simple lesson, can Claude skip the subject reference file in `k12-lesson-plan-creation` and just start drafting?**

The skill doesn't allow that. Anthropic's `k12-lesson-plan-creation` makes loading the matching subject file, such as `references/science.md` for a science lesson, mandatory. In its words, "Drafting a lesson without first reading the subject reference is a critical failure."

That file holds the complete instructions for the subject: the priorities for clarifying questions, curriculum branching, grade-band structures, section structure, non-negotiables and what goes on each page. The skill tells Claude to treat the loaded reference as its full skill instructions for that turn.